While approving a reply to an unhappy customer, Gareth, who owns a camping gear store, adds that he will pay for the fix himself if the manufacturer says no. Should that promise go into the email?

In the refund-denial example of the ticket-deflector skill, from Anthropic's Small Business plugin, it does not. The owner in that sample approves a draft offering a warranty claim on a stand mixer with the words: "Good. Send it, and if the claim gets denied I'll eat the repair cost." The example treats the second half as a new commitment the owner just made. It stays out of the customer email and goes into the notes on the customer's HubSpot contact, so it is there if the claim is denied.

The logged note records it this way: "Owner has agreed to cover repair cost personally if the warranty claim is denied."